**When Claude's turn ends but a tool is still running**

The end of a turn does not always end an async tool loop on the Claude Messages API. If background work remains, Anthropic's Python example saves the response to `messages` and gives the running calls up to 30 minutes for one to complete. A completed call yields a late result, which the loop sends in its next request. Two outcomes stop the loop instead: the 30 minutes pass with nothing finished, or the turn ended with nothing running. The waiting period is defined by one constant:

```python
MAX_IDLE_SECONDS = 1800
```